The `remaining` field of `task_budget` (Claude API task budgets, beta header `task-budgets-2026-03-13`) states how much budget is left over from a prior request. It is optional, and omitting it makes it equal to `total`. A developer carrying a budget across compaction can use it to pass their own figure forward:

```json
{"type": "tokens", "total": 100000, "remaining": 95000}
```

One combination causes trouble. Decrementing `remaining` while also resending the full history under-reports the budget, and a model such as claude-opus-5-6 then finishes earlier than the budget actually allows.